**Resumable Messages at a glance: header, platforms, terms**

Resumable Messages is in beta and uses the header `resumption-2026-10-08`. It is offered on:

- Claude API
- Amazon Bedrock (not in AWS GovCloud)
- Amazon Bedrock `bedrock-runtime` (InvokeModel only, not Converse; not in AWS GovCloud)
- Claude Platform on AWS
- Claude Models on Google Cloud, both Anthropic managed and Google managed
- Microsoft Foundry

The feature is provided under the customer's agreement with Anthropic, such as the Commercial Terms of Service, and under the Beta Services section of the Service Specific Terms.